A 3D-printing shop lets customers upload models, and an agent repairs the meshes. The first prototype ran every job in one shared folder on a spare desktop, where files from different orders kept getting mixed up.

Claude Managed Agents on Amazon Bedrock (beta) runs an agent's built-in tools, called its agent toolset, in a sandbox. The sandbox sits either in the developer's own AWS account or on the developer's own machine, and the choice is made for each session.

For customer orders, the AWS account option fits. Amazon Bedrock AgentCore Runtime runs the built-in tools there and gives each session a container of its own, so one session per order means one container per order. The developer selects it by setting the session's `environment_id` to the ARN of the AgentCore Runtime or one of its endpoints. For experiments on the desktop, she uses her Amazon Bedrock project's self-hosted environment ARN.